**Making a Slack channel follow inherited Claude settings again**

A Slack channel that was given its own Claude setting can return to what its workspace or the Claude Tag **Slack** page specifies. With the Claude Tag API (beta, Claude Enterprise plan), do this by updating the channel and giving that setting the value `null`. One setting refuses this treatment: `reply_mode`, which governs reply timing, takes `{"type": "automatic"}` in place of being cleared. The body below handles both cases:

```json
{"settings": {"instructions": null, "reply_mode": {"type": "automatic"}}}
```